A dental-lab order assistant is deployed by a job that can already obtain an identity token from its CI system. What the developer lacks is a way to tell Terraform who the job is and where that token sits.

A federation profile gives the Anthropic Terraform provider this information for the Claude API. First the job saves its workload identity token to a file. The profile then names the federation rule, the service account, the organization, and that token file. If the rule covers all workspaces or more than one, the profile's `workspace_id` setting also names the workspace to use. The developer saves the profile as `configs/<name>.json` in the configuration directory, here `configs/lab-deploy.json`, and selects it by name:

```bash
export ANTHROPIC_PROFILE=lab-deploy
```

Any `ANTHROPIC_API_KEY` or `ANTHROPIC_AUTH_TOKEN` must be removed from the job, because it would win over the profile without a warning unless the provider block sets `profile`.